By 2027, all US federal agencies are required to adopt Zero Trust. The United States is also one of three countries, together with Australia and the United Kingdom, whose governments have already issued guidance on Zero Trust. Both the deadline and the three countries are given in Anthropic's guide "Zero Trust for AI Agents."